Exactly one year separates a release on February 17, 2026 from an earliest possible retirement on February 17, 2027. Anyone drawing up a migration schedule should read the second date as "not sooner than", since it names the first day retirement could occur and not a fixed end. The model with this timeline has the status "Active (legacy)" and the Claude API model ID `claude-sonnet-4-6`; it is Anthropic's Claude Sonnet 4.6.